Writing the onboarding checklist for a new hire falls to the lone Python developer at a tide-forecast startup. The list has to get a clean machine talking to the company's data-cleanup agent on AWS with no hard-coded keys.

For Claude Managed Agents on Amazon Bedrock (beta), the code is two lines in the Python SDK:

```python
from anthropic import AnthropicBedrock

client = AnthropicBedrock()
```

The constructor needs no arguments here because the client finds credentials through the default AWS credential chain. The rest of the checklist is about the environment:

- Supply an IAM role's credentials for signing requests.
- Point `AWS_REGION` at a region where Claude Managed Agents is available.
- Make sure `AWS_BEARER_TOKEN_BEDROCK` is unset, so the client signs requests with the AWS credentials.

Requests from this client go to `https://bedrock.{region}.amazonaws.com/anthropic`.